**`forceRemoteSettingsRefresh`**

`forceRemoteSettingsRefresh` is a Claude Code setting that blocks startup until server-managed settings are freshly fetched. The block applies in sessions that fetch server-managed settings. It is an enterprise setting with `Managed` scope, which means only the settings an organization deploys can contain it, and user, project, and local files cannot.